Linked billing is currently a beta feature of Claude Platform OAuth. With it, a customer links their own Claude organization to the OAuth app that you registered for your product, and that organization can then pay for the Claude usage it causes in your product. The feature has one required beta header, `user-profiles-billing-2026-10-01`, and only requests that send the `billing_policy` field need it. Claude Platform OAuth is prerelease software: endpoints, parameters, and behavior can change during the beta, and it might not be suitable for production use.